**The memory object: location, identity and fingerprint**

In the beta memory endpoints of the Claude API on Amazon Bedrock, a memory is represented by a `BetaManagedAgentsMemory` object, a text document at a path inside a memory store. The Create a Memory endpoint returns this object. Its example 200 response, filled with placeholder values, shows the shape:

```json
{
  "id": "id",
  "content_sha256": "content_sha256",
  "content_size_bytes": 0,
  "created_at": "2019-12-27T18:11:19.117Z",
  "memory_store_id": "memory_store_id",
  "memory_version_id": "memory_version_id",
  "path": "path",
  "type": "memory",
  "updated_at": "2019-12-27T18:11:19.117Z",
  "content": "content"
}
```

Three groups of fields deserve separate study.

**Location.** The `path` resembles a file path, for example `/projects/foo/notes.md`. It begins with `/` and consists of 1 to 20 segments, the pieces between slashes; the example has three. No segment may be empty, and neither `.` nor `..` is allowed as a segment. Letter case matters, so `/Notes.md` and `/notes.md` are different paths.

**Identity.** Retrieving, updating or deleting a memory is done by passing its ID. That ID does not change when the memory's path changes, so an application that saved the `id` from the create response can still reach the memory after it has been moved to another path.

**Fingerprint.** `content_size_bytes` and `content_sha256` are set on every memory object. This holds even when the response uses `view=basic`, the setting of the `view` query parameter under which `content` comes back as `null`. Comparing these two values with earlier ones reveals whether a memory has changed, and the text itself never has to be fetched for the check.